A game-modding hobbyist runs an agent server on his desktop and wants to let an asset-renaming agent loose for an evening. He assumes that the agent will see only the folder he points it at.

In a local worker experiment against a self-hosted Claude Managed Agents server, that assumption is wrong. The worker is the process that runs the agent's tools, and it gives the agent an unrestricted shell that runs as you. The agent's commands can read everything that you can. On the machine that runs the quickstart stack, that includes the keys in `.env`.

Two precautions apply. First, prefer a disposable machine. Second, open a new shell where `ANTHROPIC_API_KEY` isn't set, which keeps the server API key out of the worker's variables. In that shell, run the three `export` lines that `cma-server-admin bootstrap` printed (`ANTHROPIC_BASE_URL`, `ANTHROPIC_ENVIRONMENT_ID`, and `ANTHROPIC_ENVIRONMENT_KEY`), and then start the worker.